**Moving to a cloud provider: do we keep schema-constrained JSON from Claude?**

*We prototype on the Claude API, but production might end up on AWS, Google Cloud or Microsoft. Will we lose the feature that makes Claude follow a JSON schema, or drop to some preview version?*

You keep it. The feature is called structured outputs, and its status is stable on each of these platforms:

- Claude API
- Amazon Bedrock
- Amazon Bedrock (bedrock-runtime)
- Claude Platform on AWS
- Claude Models on Google Cloud (Anthropic managed)
- Claude Models on Google Cloud (Google managed)
- Microsoft Foundry

Support also depends on the model, so confirm that yours is a supported one. Examples include `claude-opus-5-6`, `claude-sonnet-5-6` and `claude-haiku-4-5-20251001`.